**When fallback works in one feature and not in another**

An application can fall back from Claude Fable 5 to Opus 4.8 correctly on normal chat turns and still show refusals elsewhere. Fallback must be present on each API call, and it can go missing without warning wherever a request is assembled separately. The fix is an audit of all request-building code, with the fallback set explicitly at each entry point. Common places to inspect are the retry button, message regeneration and the continuation sent after tool use.